Once an agent and an environment exist in Claude Managed Agents (beta), each run needs a session that ties them together. The session can carry a name of its own and attached material, for instance a repository to review. In TypeScript one call covers this: `client.beta.sessions.create()`, with the name in `title` and the attachments in `resources`. Here `agent` and `environment` are the objects returned earlier by `client.beta.agents.create()` and `client.beta.environments.create()`.

```typescript
const session = await client.beta.sessions.create({
  agent: { type: "agent", id: agent.id, version: agent.version },
  environment_id: environment.id,
  async_tools: { type: "enabled" },
  title: "Code review session",
  resources: [
    {
      type: "github_repository",
      url: "https://github.com/owner/repo",
      mount_path: "/workspace/repo",
      authorization_token: process.env.GITHUB_TOKEN,
      checkout: { type: "branch", name: "main" },
    },
  ],
});
console.log(session.id, session.status);
```